An unreadable string in an advisor result is expected when `claude-opus-5-6`, the newest Opus model, serves as advisor in the Messages API's beta advisor tool. The executor model can still use that advice on later turns. Pass the whole assistant content back without altering it, and during the next request the server decrypts the guidance and places it in the executor's prompt. The encrypted variant is named `advisor_redacted_result`. Verbatim round-tripping is the rule for every `advisor_tool_result` block, whichever advisor model produced it.